**`ANALYZE` printed warnings about system tables after my restore. Problem?**

*I renamed the databases for our self-hosted Claude Managed Agents restore on Kubernetes and ran `ANALYZE;`. Also, what is that step for?*

Those warnings are safe to ignore. `ANALYZE` rebuilds the statistics PostgreSQL uses to plan queries, and you run it on the restored database once the swap has given it the live name. On Kubernetes, connect to `<database>` as `<role>`, both taken from your server's connection string:

```sql
ANALYZE;
```

The Docker Compose equivalent runs inside the `postgres` container, which supplies the two variables:

```bash
docker compose exec -T postgres sh -c 'psql -U "$POSTGRES_USER" -d "$POSTGRES_DB" -c ANALYZE'
```